`case "allow"` handles the Claude Managed Agents custom tool calls whose `agent.custom_tool_use` event has `evaluated_permission: "allow"`. The client asks nobody for approval and sends no confirmation. It executes the tool and returns the output in one `user.custom_tool_result` event. In this TypeScript SDK example (beta namespace), `callTool` is a function that you write to run the tool:

```typescript
case "allow": {
  await client.beta.sessions.events.send(session.id, {
    events: [
      {
        type: "user.custom_tool_result",
        custom_tool_use_id: event.id,
        content: [{ type: "text", text: await callTool(event.name, event.input) }]
      }
    ]
  });
  break;
}
```